While testing a new build of a Model Context Protocol (MCP) client, QA engineer Yusuf clicks an install link for a local server. A notice appears with the command, counts down five seconds, and runs it unprompted. He finds no way to back out.

Yusuf should file this against SEP-1024, the MCP proposal created on 2025-07-22. A client offering one-click local server configuration MUST get explicit approval from the user through an affirmative action, such as clicking a button or ticking a checkbox. It MUST give the user an option to cancel the installation. It also MUST NOT proceed when consent is denied or simply never given, which is what the countdown does. His bug report can ask for an approve control, a cancel control, and no execution without approval. The current MCP specification holds the authoritative requirements, as SEP-1024 is historical.